**Go client for Claude Models on Google Cloud (Anthropic managed): package, constructor, and is it out of beta?**

The package is `googlecloud`, the constructor is `googlecloud.NewClient(ctx, cfg)`, and the client is in beta.

```go
import "github.com/anthropics/anthropic-sdk-go/v2/googlecloud"
```

The `cfg` argument is a `googlecloud.ClientConfig` value. Supply the workspace ID by setting `WorkspaceID` on that config or by setting the `ANTHROPIC_GOOGLE_CLOUD_WORKSPACE_ID` environment variable.

The Anthropic Go SDK has two Google Cloud packages that are easy to mix up. `googlecloud` serves the Anthropic-managed offering, and `vertex` (`github.com/anthropics/anthropic-sdk-go/v2/vertex`) serves Claude Models on Google Cloud (Google managed).